Defining a role-based access control (RBAC) group called, for example, "Engineering" takes three lines of Terraform with the Anthropic Terraform provider. The minimal configuration names the group and leaves everything else unset:

```terraform
resource "anthropic_beta_rbac_group" "example_beta_rbac_group" {
  name = "Engineering"
}
```

"Engineering" here is just the sample value used in the provider's documented example. The resource type doing the work is `anthropic_beta_rbac_group`.